**`speed` and `effort`: what each falls back to**

`speed` and `effort` are settings inside the `model` field of a Claude Managed Agents (beta) agent, and an update to a new model resets whichever one it omits. An omitted `speed` becomes `"standard"`; the value `"fast"` runs the model in fast mode at premium prices. An omitted `effort` gets a default level for the new model, provided that model takes an effort level. That default might differ from the model's Messages API default, so choose the level again, beginning with the one recommended for the new model.